Unlike the link for Claude Opus 4.1 (https://www.anthropic.com/claude-opus-4-1-system-card), which names a model family, the address https://www.anthropic.com/claude-4-system-card contains only the number 4. It leads to detailed documentation of the Claude 4 models, gathered in one system card, a document that describes Claude models in detail. The title of that document is the Claude 4 System Card.